**The EFS terms turned out to be closed to our company, so I assume the whole application was wasted effort?**

Not necessarily. When the Verification Portal page for Enterprise Frontier Safeguards (EFS, in beta) reads **You're approved** next to a **Set up organizations** button, the EFS terms aren't open to your company, but the data retention exemption is still within reach. Where Legacy zero data retention (Legacy ZDR) applies, you can get it during the Finish setup step. The exemption lets an organization that already has Legacy ZDR use supported Covered Models, the models that require data retention, under Legacy ZDR. It covers only internal-use organizations without HIPAA readiness turned on. For EFS itself, click **Contact support**.